`response_inclusion`, on the `web_search_20260318` web search tool in Claude Platform's beta Messages API, sets how the tool's result blocks appear in the API response when a completed `code_execution` call in the same turn consumed the result. The default, `"full"`, returns the complete content. The value `"excluded"` drops the nested `server_tool_use` block and its result block entirely. Two kinds of results always come back in full so they can be sent back on the next turn: those from direct calls, and those from `code_execution` calls that paused before completing.

```json
{"type": "web_search_20260318", "name": "web_search", "response_inclusion": "excluded"}
```